The version constraint `~2.1.0` on a Claude Code plugin dependency from a git-backed source limits which releases of that dependency reach users. People who have your plugin installed keep receiving `2.1.x` patches and never move to `2.2`. When you want a newer release, you upgrade on your own schedule: test your plugin against that release, then publish a new version of your plugin with a wider constraint.

```json
{ "name": "secrets-vault", "version": "~2.1.0" }
```